Risk and stress-test analytics run only on a saved portfolio, so a prep document lacks them in two cases: the advisor withheld agreement to the save, or the analytics platform's security search failed. Each case has a fixed sentence that Claude says word for word in place of its report of writes. For the failed search it reads: "[platform]'s risk and stress-test analytics aren't in this prep: its security search failed, so no position could be keyed and nothing was saved." Claude adds no prompt to reconsider and offers nothing needing a saved portfolio. Both sentences belong to `/pre-meeting` in Anthropic's Claude for Financial Advisors.